**Finding the accounts a perimeter has to let through**

A platform that runs a VPC Service Controls perimeter needs to know which accounts to allow when it offers Enterprise Frontier Safeguards (EFS), a beta feature, on Claude Models on Google Cloud (Google managed). The required ones are the EFS service accounts. They can be read from the commands for linking a project and the commands for granting access to the key, or from the Terraform module for EFS, where the file that lists them is `cms-setup/accounts.tf`.